**An analyst wants the reports that an agent wrote to `/workspace` months ago. Can she fetch them after we uninstall self-hosted Claude Managed Agents from Kubernetes?**

Copy them before you start. The uninstall deletes the `cma` and `cma-server` namespaces with everything in them: Secrets, any database running there, and the sessions' `/workspace` volumes. Age offers no protection, since every session loses its files, however old it is.

Two things outlast the uninstall. A database outside those two namespaces isn't touched. Also, if your storage class's reclaim policy is `Retain`, the disks behind the deleted volumes stay until you delete them, so add that cleanup to your plan.